**I'm writing my own parser for Claude API streaming events. Can I treat every incremental update as plain text?**

No. The `content_block_delta` event, which carries an incremental update (a delta) to one content block of the response, can hold more than text. The evaluation set of the Claude Cookbook's Retrieval Augmented Generation guide, published July 2, 2024, lists two types of delta for this event: `text_delta` and `input_json_delta`.

A parser should therefore check which kind of delta arrived before handling it. One written only for `text_delta` would miss the `input_json_delta` case. The count of two reflects the Claude API as described at that date.